**One shared allowance of 300 requests per minute**

Every `GET` request and every validation request in the Claude API's Plugins API (Claude Enterprise only) draws on a single allowance of 300 requests per minute. The count is kept for the organization where the key was created; for a key without an organization of its own, the parent organization is the one counted. A script that loops over many Plugins calling List Plugin Installation Settings, at `/v1/organizations/plugins/{plugin_id}/installation_settings`, uses up the same allowance as the other Plugins API reads.